A platform engineer at a bank's internal tools team keeps a small factory function that builds Claude clients. Its type hints for the network layer and the proxy setting were borrowed from the SDK's top-level namespace. After upgrading the Anthropic Python SDK from 0.x to v1, those names can no longer be found.

Version 1 removed the exports `anthropic.Transport` and `anthropic.ProxiesTypes`. They were unused aliases of `httpx` types, and the SDK is now built on `httpx2`, an API-compatible fork of `httpx` maintained by the Pydantic team. The engineer should name the `httpx2` types directly: `httpx2.BaseTransport` or `httpx2.AsyncBaseTransport` for a transport, and `httpx2.Proxy` for a proxy. A plain proxy URL string also works:

```python
from anthropic import Anthropic, DefaultHttpxClient

client = Anthropic(
    http_client=DefaultHttpxClient(proxy="http://my.proxy.example"),
)
```